**Developer telemetry variables removed without a managed endpoint**

Claude Code can drop a developer's OpenTelemetry variables even when the endpoint didn't come from managed settings, the administrator's configuration for all users. On v2.1.251 or later, the same removal happens if the program that launches Claude Code places an OTLP endpoint in the startup environment, and that program's own variables survive. Two launchers can do this: the desktop app and the runner of a self-hosted environment.